**Can I explain a denial to the agent?**

*When the ant CLI asks "Allow tool call?" for my Claude Managed Agents session, I'd like to refuse and also say what was wrong with the call. Is that possible, and what gets sent?*

Yes. The **Allow tool call?** prompt in `ant beta:sessions connect` (ant CLI 1.32.0 or later) appears when a tool call awaits approval, and it offers three options:

- **Yes**
- **No**
- **No, and tell the agent why**

Pick the third and type your explanation. Whichever option you choose, the CLI submits it as a `user.tool_confirmation` event. A reason you type travels in that event as its `deny_message`.